An engineer at an insurer notices that her claims agent behaves a little differently each month. Some of the change follows new features, but she worries an attacker could be nudging it so slowly that no single day looks alarming. Anthropic's Zero Trust for AI agents guide addresses this at the Advanced tier of baseline establishment, described as continuous baseline refinement with drift detection. A baseline is the record of an agent's normal behavior, and at this tier it is updated as that behavior legitimately evolves. The same monitoring looks for gradual drift, which might indicate slow poisoning attacks. Alerts fire in both cases: when an anomaly appears suddenly and when behavior diverges gradually over time.